To get a connector's total classified tool calls for a day, add three fields from the Claude API's beta Get Connector Usage endpoint (`GET /v1/organizations/analytics/connectors`; Claude Enterprise plan, `read:analytics` scope). The sum works because no call on a classified surface appears in more than one of them or in none. A trusted annotation saying read-only sends the call to `read_call_count`, one saying not read-only sends it to `write_call_count`, and lacking a trusted annotation sends it to `unclassified_call_count`. All three measure tool calls rather than the number of users.